You can rewrite a Claude Tag Bundle's read-only list without touching its write access list: send the one and leave out the other. Within the list you do send, nothing is merged, and any GitHub repository missing from it is dropped from that list. That is the behavior of `repositories.update` in the Python SDK, which belongs to the Claude Tag API (beta, Claude Enterprise organizations only).

```python
client = anthropic.Anthropic()

result = client.beta.organization.claude_tag.bundles.repositories.update(
    "capp_011CZkZjLP1cWxj5EtMmdgbq",
    read_only_repositories=["acme/docs"],
)
```